A registered patent agent at a robotics startup usually works on patent filings, but today the chief executive hands him a letter complaining about the company's logo. He assumes the protection covering his patent work covers this analysis too.

The cease-desist skill in Anthropic's claude-for-legal ip-legal plugin says it does not. When a registered patent agent triages a non-patent matter, meaning trademark, copyright, open source, trade secret, contract or anything else outside USPTO practice, the skill marks the memo "CONFIDENTIAL — NOT PRIVILEGED." Its stated reason is that a registered patent agent's privilege is limited to patent prosecution before the USPTO, citing *In re Queen's University at Kingston*, 820 F.3d 1287 (Fed. Cir. 2016). The block tells him to treat the memo as confidential, store it with care, bring it to counsel, let counsel mark it, and not forward it as a privileged document.